**My handler switches on `error_code`, but some `400` and `403` responses from the project tags endpoints don't include one. What should the fallback branch tell the user?**

Base the fallback message on the status. In the Claude Admin API for project tags (beta, header `ce-project-tags-2026-10-09`), a `400` error without an error code has these possible causes:

- The body or a query parameter is malformed.
- The request breaks the limit on tag keys in a request, or the limit on tags on a project.
- An ID is missing a prefix that the endpoint expects. The ID in a classic project's URL is one example.

A `403` error without an error code means that the Admin API key lacks the scope that the request needs.